**Q: Quick check on proposals in the Small Business plugin: if my preference is Word, I'm still offered the HTML page too?**

Correct. In Anthropic's Small Business plugin, the owner's document format preference governs Step 5 of the `proposal-builder` skill. The HTML artifact, the plugin's styled page, is the default there and is always offered regardless of what the owner chose.

The file formats are the conditional part. DOCX and PDF versions of a proposal are produced only when the preference calls for them. An owner who stored `docx` as the `Output preference` therefore gets the Word file and is offered the HTML artifact as well.